Standing context in Claude Code Projects is the information that carries across a project's threads, the parallel sessions Claude starts for each task. It comes from three sources: project memory, project instructions, and the project's repositories, files, and environment. You set each of them once rather than repeating it per task. Projects are in public beta on Pro, Max, Ultra, Team, and Enterprise plans.